An incoming inspector finds parts that look wrong and wants them written up quickly. She cannot point to the rule they break, and she would prefer to leave out the places where no suspect stock turned up.

The `inspection-to-capa` skill in Claude for Manufacturing holds firm on both points. It tells Claude to write the nonconformance report (NCR) against a cited requirement, with quantity and location. When the requirement cannot be located, the chain blocks at step 2 and Claude is never to invent one. The skill treats that block as a complete and honest outcome.

All five containment locations are addressed in the report, including any with a zero quantity. The reason lies in how people read a gap: an omitted location reads as "none there" rather than "not checked."